**Why the wildcard member stays empty**

Noor, a DevOps contractor, is tidying a client's Google Cloud permissions. To save typing, she considers giving Claude read access through a single entry ending in an asterisk that covers everyone admitted to the pool.

In a Claude Tag Google Cloud identity connection, Claude exchanges a short-lived token at a workload identity pool and, without a service account, acts as the federated identity. The rule for its IAM roles has two parts: grant only what Claude needs, and grant nothing to the pool-wide principal set:

```text
principalSet://…/workloadIdentityPools/claude/*
```

Two narrower members exist. A `principal://` member with a full subject names one agent, which is Claude's identity in one Slack channel. A `principalSet://` member ending in `attribute.org/<your organization ID>` covers the organization's agents, provided the provider maps `attribute.org` from `assertion.tenant`. Noor uses one of those, resource by resource.